NVIDIA OpenShell is an open source runtime for agents, licensed under Apache 2.0. It denies any file or network access that `policy.yaml` does not allow, enforces that policy outside the agent's process, and logs its network decisions. In the Claude Managed Agents OpenShell demo in anthropics/claude-quickstarts, the policy covers the sandbox and nothing beyond it. `web_fetch`, `web_search`, and MCP servers run on Anthropic's side, so they never pass through the sandbox.